A team lead whose senior engineers still doubt that AI coding tools will last wonders whether opinion at other software companies has shifted. Vladislav Tankov, CTO at JetBrains, addressed this in an interview with Anthropic published August 13, 2026. He said he had been with JetBrains for 10 years and that the company was among the very first customers of LLM providers, the companies that supply large language models. By his account, over the preceding year JetBrains went from having AI skeptics both among its customers and inside the company to seeing that AI is here to stay, which he called a big and foundational change in the technology industry. "Literally every skeptic in the company has changed," he said.